The built-in safety check in Claude Code, which runs Claude Desktop's sessions, reviews Claude's actions in Auto mode when the model provider, such as Microsoft Foundry, doesn't. It ends on February 16, 2027, at 10 AM Pacific Time (18:00 UTC), for all organizations. Announcements about the change call this built-in check "client-side checks" and call the provider's review "server-side checks".